**Q: We're reviewing Claude skill downloads and want to separate company skills from people's personal ones, and also spot those that came with a plugin. What does the record give us?**

A `claude_skill_downloaded` activity in the Claude Compliance API feed (GET `/v1/compliance/activities`) has optional fields for both:

- `scope`: "organization" for the organization's skill, "personal" for a member's own, or "unspecified"
- `owner_user_id`: the member who owns the skill, left unset when the organization owns it
- `plugin_id`: the plugin that carries the skill, if there is one
- `marketplace_id`: that plugin's marketplace, if any
- `skill_name` and `skill_version`: the downloaded skill's name and version, with the version unset for an unversioned skill

Each of these can be missing or null.